The "Estimated Schedule Effort" and dollar figures that `scc` prints are set aside during a single-system assessment, on the grounds that they describe a human team's timeline and budget and do not apply to agentic modernization. Only scc's COCOMO number is kept, as a relative index of scale. The most complex files are found with `scc --by-file -s complexity legacy/$system | head -25`, run alongside `scc legacy/$system`. This is the inventory step of `modernize-assess`, a command in the code-modernization plugin for Claude Code.